**How the Small Business plugin's router reasons about connectors**

Anthropic's Small Business plugin, kept in the GitHub repository anthropics/knowledge-work-plugins, includes a routing skill called smb-router. One of its reference files is the connector map, `connector-map.md`, which records three things for each skill: the connectors it requires, the connectors it can optionally use, and its zero-connector fallback. The router consults the map so that it does not recommend something that will partially fail, and so that it can offer the fallback path instead.

The word "required" has a narrow meaning in the map. It applies only to the connected path of a skill. According to the map, every skill works with zero connectors, and the fallback is always available.

A requirement acts as a gate, and gates are defined by category and not by vendor. A ledger gate opens for any of MYOB, NetSuite, QuickBooks, Xero or Zoho Books. A payments gate opens for PayPal, Square or Stripe, and a CRM gate for HubSpot, Monday.com, Salesforce or Zoho CRM. A storefront is either Shopify or Square, the connectors that hold orders and stock. No vendor ranks above another within a category.

The map calls its lists "the tested paths, not a wall." An owner may want a skill to use a tool that is not listed for it. In that case the router sends the request to the `build-connector` skill first, which checks the connector directory and then connects through Zapier. After the connection exists, the tool behaves like any other optional connector for that skill and is subject to the same approval gates.